An escape-room franchise sends its hint-writing traffic to Claude through a gateway owned by head office. The gateway looks only for `X-Api-Key`, head office won't change it this year, and franchisees write their tools in whatever language they like.

Anthropic SDKs for API version `2026-10-21` send the key as `Authorization: Bearer <key>`, so each franchisee has to get it into `X-Api-Key` again. The technique depends on the language.

Three SDKs keep the key on the client and move it out of `Authorization` as requests leave:

- Python: an `auth` function on the HTTP client
- PHP: a middleware
- Ruby: a middleware

Four SDKs set the header by hand:

- TypeScript: `defaultHeaders`
- C#: `ExtraHeaders`
- Go: `option.WithHeader`
- Java: `putHeader`

In TypeScript, C# and Go, the hand-set header is paired with a setting that keeps a credential from also going out in `Authorization`. PHP's client-level `extraHeaders` must not be used for this.